**Q: Do I need to strip thinking blocks from the history before moving a conversation to another model? I don't want to pay for reasoning it can't use.**

No stripping is needed. Whether the conversation is moving to Claude Opus 5.6 or away from it, continue to send the complete history in your Messages API requests, thinking blocks included. Thinking blocks are the parts of earlier responses that hold a model's reasoning.

The API sorts them out for you. Any thinking block that the receiving model can't read is dropped, and you aren't billed for a dropped block. For example, when a conversation goes from Claude Opus 5.6 to Claude Opus 5.5, the Claude Opus 5.6 thinking blocks are dropped at no charge.